**How permission policies treat scripted calls**

A permission policy can require your confirmation before a tool call runs. In Claude Managed Agents sessions with async tools (beta, header `managed-agents-2026-04-01`), where the agent calls tools from scripts, policies apply call by call, to each call a script makes. When a call needs confirmation, it stays unstarted until you allow it. The wait is narrow: only the code that depends on that call's result has to stop for it.